**What does Delete project remove in the new projects experience?**

*One of our Claude Enterprise projects has `is_coordinated: true`. What exactly goes away if I delete it with the Compliance API, and what if something is running?*

That flag marks the new projects experience, where a project is one ongoing conversation in which Claude coordinates work and starts a thread for each task. Delete project removes such a project along with its remote sessions, its attachments, and the memory that Claude keeps for it. A session that is running stops. After the call succeeds, the Compliance API no longer returns what was deleted, and the stored content is then erased. Some content can remain, for example some remote sessions and the artifacts that sessions published.